**Q: Switched to `claude-fable-5-1` and my forced tool call now returns 400. Why?**

Claude Fable 5.1 and Claude Mythos 5.1 don't support the `tool_choice` types `any` and `tool`, and a request that uses either one gets a 400 error. The other two types, `auto` and `none`, behave as before, so change the request to one of those.

If you forced the call because you wanted tool inputs that always match your schema, these models offer two other ways to get that guarantee: strict tool use or structured outputs.